# How to rewrite `managedMcpServers` entries for Claude Desktop

`managedMcpServers` is the Claude Desktop managed key whose entries define MCP server connectors. Release v1.40609.0 (2026-08-27) deprecated several entry forms and accepted them until October 7, 2026, 12:00 PM Pacific Time. After that, an entry in an old form is rejected and its connector is unavailable until rewritten. Work through each entry in this order.

1. **Settle the transport.** Delete `transport: "builtin"`. A built-in Microsoft 365 or GitHub entry takes no `transport` at all. Any other entry that lacks one needs `transport: "http"`, `"sse"` or `"stdio"`.
2. **Delete `source`.** This field is the exception to outright rejection: the desktop ignores it, but a customer-run Apps Gateway refuses it.
3. **Collapse scopes into strings.** `scopes` becomes `scope`, a single space-separated string. `oauth.scopes`, or `oauth.scope` written as a list, becomes `oauth.scope` as one string.
4. **Check the type of `oauth`.** It must be `true` or an oauth object, never a number or a string.
5. **Replace `authorityHost`.** On the Microsoft 365 entry, a GCC High tenant uses `azureCloud` instead, as in this fragment:

   ```json
   "server": "microsoft365",
   "azureCloud": "us-gov-high"
   ```

   The published bootstrap JSON schema began rejecting `authorityHost` with v1.40609.0, so schema-checking tools flagged it while the app still mapped it to `azureCloud`, which it did until October 7, 2026.
6. **Search `toolPolicy` for `ask-session`.** Change it to `ask`. After the cut-off the value is unrecognized, which makes a managed server's entry invalid. The same value deserves a search in `builtinToolPolicy`, where it is treated as `ask`, and in `orgPluginSettings[].tools[].permission`, where it is treated as `blocked`.